Because most email is read on mobile, as Anthropic's marketing plugin puts it, marketing emails should be designed mobile-first. The plugin further advises scannable copy, a single primary call to action that stands out visually, personalization (name, company, behavior) where possible, and subject lines built on urgency, curiosity or clear value. Send times, layout, subject lines and call-to-action wording should all be tested. This email guidance sits in the plugin's `content-creation` skill.